Before approving an AI assistant for the sales floor, a head of revenue operations at a furniture wholesaler asks two questions: will the company's data be used to train the model, and will there be a record of activity?

Anthropic's Claude for sales page answers both. It says Claude comes with enterprise security and full audit trails. On training, it says Claude does not train on your data by default on Team and Enterprise plans.

She should note the two conditions in that last statement when she writes up her recommendation. The no-training position is described as the default, and it is stated for the Team and Enterprise plans specifically. The plan that her company buys therefore matters to her first question.